**I'm about to start modifying messages inside a Claude SDK tool runner loop. What becomes my responsibility?**

The validity of the conversation does. When your loop body changes the beta tool runner's messages, known as taking over message history, the runner appends neither the assistant message nor the tool results from that turn. Three rules follow:

- Append both the assistant message and a tool result yourself if you want the turn to count.
- Change state only conditionally, so the loop can still exit when Claude makes no tool calls.
- Bound the loop with `max_iterations`. The name is `maxIterations` in C# and PHP, `.maxIterations()` in Java, and `MaxIterations` in Go.

The takeover applies per iteration, so turns you leave alone still get the automatic append.